Web search runs as a server-side tool on Claude Platform, and an organization that relies on it may want a record of that use along with its token consumption. For Claude Console organizations, the legacy Usage and Cost API keeps track of it under the name server tool usage, through the endpoint `/v1/organizations/usage_report/messages`. Because that API is legacy, a new integration should start from the Usage and Cost Analytics API, currently in beta.